A run that ends early because its output was cut off can be mistaken for a quick success when latency is being measured. The Claude Cookbook's Python notebook on multi-agent latency guards against this by labeling such answers, for example `[lead hit max_tokens; answer truncated]`, ahead of the partial text. The label is applied when the Messages API returns `stop_reason` equal to `max_tokens`. It is part of the loop's finishing check, which treats an agent as done once `stop_reason` is anything but `tool_use` or the response requests no tools.